**Q: How does the bar prep skill mark whether my state's law differs on a question?**

With a tag at the rule level, placed inside the question. The `bar-prep-questions` skill (Law Student plugin, Anthropic's claude-for-legal repository) tells Claude to scope the tag to the specific rule tested. Where there is no material divergence, it looks like this:

```
[CA does not diverge on UCC § 2-207 — this answer holds on the CA bar.]
```

Claude is told not to blanket-apply a subject-level tag across all questions, because students stop reading a repeated tag and it hides the divergences that matter. The tag is skipped when a question is CA-specific by construction, such as a CA Community Property question on a state-specific essay day.